A rollback complicates the audit at an online bookkeeping service. The team had switched the link between Claude and its ledger server to new signing credentials, changed its mind, and returned to the earlier ones. A second machine may never have picked up the reversal.

On a Claude Enterprise MCP tunnel, those credentials are certificate authorities (CAs), and the tunnel check compares a list of expected CAs with **Certificates** on the tunnel's page. Going back to the old CA doesn't automatically take the new one off that list. Whenever a proxy might still serve a certificate issued by the new CA, add the new CA's fingerprint. This includes a proxy on an added host, such as the team's second machine.

Revoking a CA makes requests fail immediately on any install that still uses it.